Choosing 720p brings a Seedance video segment down to ~360 credits, at the price of quality loss that shows on large screens though it is fine for social-only output. The 1080p option, standard for UGC (user-generated-content style) reels, runs ~480 credits per 12s segment and carries the recommendation. A third option, Auto, leaves the pick to Seedance according to the reference image's aspect and usually ends at 1080p. The QuickDesign skill in anthropics/claude-plugins-community raises this resolution question only if the brief left it open and the cost multiplier is ≥2x.